An HR director hesitates before letting Claude link to the company's shared drive. Her question is whether a junior employee could ask the assistant for a folder that the employee cannot normally open. Connector governance in Claude Enterprise speaks to this. Connectors are the links that give Claude context from services such as Google Drive, Gmail, and Slack, and they respect the permissions users already have in the underlying systems. A person's existing access in the drive therefore still applies when working through Claude. Admins hold two further levers: they approve which connectors are available across the whole organization, and they set per-tool permissions. The director can ask her admin which connectors have been approved org-wide and how each tool's permissions are set.